**Q: Cost aside, my hunch is that a clone-and-lipsync chain for matching voices in QuickDesign breaks more easily than the built-in option. Fair?**

That matches the argument in the QuickDesign skill's voice-continuity reference. In a clone → TTS (text-to-speech) → silent generation → lipsync pipeline, each step is a separate API call, and the reference points out that one transient failure stalls the whole pipeline. The built-in option is `audio_urls`, the Seedance 2.0 R2V (reference-to-video) parameter that takes an audio clip as a voice reference and that the QuickDesign CLI exposes as `--reference-audio`. The reference describes it as "one parameter on one API call."